**Q: Our org shows `skills_enabled: false`, yet a developer's Claude Code is happily running a skill. Is the API reporting it wrong?**

The value can be correct. In the Claude Compliance API response of `GET /v1/compliance/organizations/{organization_id}/settings`, `skills_enabled` covers two things: whether members can use skills in Claude, and whether Claude Code can sync skills and plugins from Claude. It does not reach files that live locally. With the setting false, Claude Code can still use skills and plugins on a member's computer, so a skill stored on your developer's machine would explain what you saw. There is a second exception: plugins can still work in some organizations when the value is false. Don't read false as proof that no skill or plugin runs anywhere.